Checking difficulty headroom, a task design step in Claude Platform's eval health checklist, means examining the spread of scores whenever results for an eval already exist. The number to watch at the high end is the baseline, the score of the starting model, prompt or configuration. Once that baseline sits at about 95% or higher, the eval cannot discriminate at the top: the strongest systems under comparison look alike in its results, whatever their real differences.